Showing an inbox, finding messages through agentic search and offering AI-powered help with email are the three capabilities of an IMAP assistant that Anthropic publishes as sample code for the Claude Agent SDK. The assistant is an in-development demo, meant to run locally rather than in production or at scale. Its name is Email Agent, and its code sits under `email-agent` in the `anthropics/claude-agent-sdk-demos` repository.